**Which outside guidance does policy-starter look up?**

After the scope interview and before drafting, the policy-starter skill in Anthropic's ai-governance-legal plugin tells Claude to run a web search for current published model policies and guidance relevant to the deployment context. The list it gives is:

- the ABA
- state bars
- ILTA
- CLOC
- NIST
- peer-firm or peer-company policies
- current state AI laws
- the EU AI Act
- sector regulators, as applicable

The search is tied to the deployment context established in the interview, meaning the setting in which the AI usage policy will be used. The selected sections are then drafted from those model policies.